Employees complain that web lookups feel slow, so Kofi, an observability engineer, wants a dashboard of search timings and failures for Claude Desktop on third-party (3P). His company uses the built-in `websearch` server, yet his telemetry collector shows no timing event from the app's own stream.

The event he needs is `builtin_websearch_call`, which the built-in `websearch` server emits on the desktop application's own stream. It carries the search provider, query length, result count, duration, and status. It never contains the query text.

Kofi sees nothing because `otlpDesktopLogLevel` is at its default, `error`. The app exports this event only when that key is `info` or `debug`, so he sets it to `info`. If he later needs the query text, it comes from elsewhere: the `tool_result` events in task or Code session telemetry, with `toolDetails` added to `otlpContentCapture`.